**Taking a Claude Code session to Claude Desktop**

If you sign in to Claude Code with a Console account or an API key and want your session in Claude Desktop, version 2.1.347 (December 14, 2026) opened that route to you. The copy is not made silently, since you are asked first. The command that performs it inside a session is `/desktop`, and the same release also gave these users the `claude --desktop` flag.